**Got a 503 with `chat_delete_remote_sessions_unconfirmed`. What happened?**

*Question:* Called `DELETE /v1/compliance/apps/chats/{claude_chat_id}` on the Claude API. 503 back, that error code. Meaning?

**Answer:** The Delete chat compliance endpoint works in a set order: a chat's remote sessions are deleted first. When the API cannot confirm that this first deletion went through, the request returns HTTP 503 with the error code `chat_delete_remote_sessions_unconfirmed`. In that case the chat itself is left unchanged, so your chat has not been deleted. The code tells you specifically that the remote-session step went unconfirmed. You can send the request again. Once the delete succeeds, the chat and its associated messages and files are gone permanently.